Whether a team works in AWS, Google Cloud or Microsoft Foundry, or calls the Claude API directly, the same legacy Fable model is within reach. AWS users have three routes: Amazon Bedrock with `anthropic.claude-fable-5-1`, Amazon Bedrock (bedrock-runtime) with `global.anthropic.claude-fable-5-1`, and Claude Platform on AWS with `claude-fable-5-1`. Claude Models on Google Cloud comes in Google managed and Anthropic managed forms, both using `claude-fable-5-1`, which is also the ID for Microsoft Foundry and the Claude API. All seven routes lead to Claude Fable 5.1.